A developer automating video-transcoding jobs has created an environment for running an agent's tools on his own render box. The worker process needs a credential, and he looked for one in the output of his creation script without luck.

For a self-hosted environment in Claude Managed Agents, the credential is the environment key, and it comes from a separate step. He generates it in the Console, on the page for that environment. The key has the form `sk-ant-oat01-...`, and he supplies it to the worker (the process that polls Anthropic's work queue and runs tools) as `ANTHROPIC_ENVIRONMENT_KEY`.

A Python worker reads it and authenticates its client with it:

```python
import os
from anthropic import AsyncAnthropic

environment_key = os.environ["ANTHROPIC_ENVIRONMENT_KEY"]
client = AsyncAnthropic(auth_token=environment_key)
```

The same value is also passed to `EnvironmentWorker` as `environment_key`.